# Lookup guide: which reference answers which data question on Claude in Microsoft Foundry

Different questions about Claude calls through Microsoft Foundry are settled in different places.

**To read Anthropic's data use terms,** open the Commercial Terms of Service and the Data Processing Addendum. One exception changes the answer: if you negotiated an agreement with Anthropic that covers Foundry, consult that agreement instead.

**To learn whether a feature falls under legacy zero data retention (Legacy ZDR),** make three checks, because the arrangement does not cover everything:

1. Anthropic's feature eligibility table shows whether the feature is marked eligible. Legacy ZDR covers the features marked that way.
2. Foundry's feature support list shows whether Microsoft Foundry offers that eligible feature.
3. The list of what Legacy ZDR does not cover gives the exclusions.

**To learn whether self-hosted Claude Managed Agents are covered,** identify the Azure subscription that holds your Foundry resource. When Legacy ZDR is enabled for that subscription, the model calls from your server receive the same coverage as other Foundry calls. If you are unsure of the subscription's retention settings, ask your Anthropic account team or your Microsoft seller.

**To find the requirements and covered features of HIPAA readiness,** the arrangement for organizations that handle protected health information (PHI), read the HIPAA Implementation Guide at https://trust.anthropic.com/resources. Before sending PHI, also check the list of what HIPAA readiness does not cover, which exists alongside the exclusion of Claude Code through Microsoft Foundry.